**Targeted checks versus a full network probe in the Zoom Probe SDK**

A narrow check and a broad network diagnosis are distinct operations in the Zoom Probe SDK, according to the validation that the Zoom plugin for Claude (a partner-built plugin in anthropics/knowledge-work-plugins) carried out on the `zoom/probesdk-web` sample. When an app needs a targeted check, the names involved are `diagnoseAudio` and `diagnoseVideo`. When it needs the comprehensive network probe, the name is `startToDiagnose`.